**I heard the eSentire Atlas plugin for Claude only has a handful of ticket tools. Is that all there is?**

No. The atlasFindings plugin on the Claude marketplace lists 19 tools for eSentire Atlas, and tickets account for six of them. Judging by the tool names, the remaining thirteen reach into findings, assets, vulnerabilities, missing patches, signal data, organizations and child customers. A few examples show the spread: `list_findings` for findings, `get_asset` for assets, `list_vulnerabilities` for vulnerabilities, `list_missing_patches` for patches, `get_signal_data` for signal data, `get_organization_tree` for organizations and `verify_child_customer` for child customers.